**Tracking down which Claude Code configuration file causes a problem**

A problem that vanishes once Claude Code runs without your user and project configuration originates in one of those two places. Test the user side first by adding `~/.claude.json` and each file from `~/.claude`, one at a time, to the fresh directory that replaced `~/.claude`. Should none of them revive the problem, test the project side. In the same shell, change to your project directory and launch without `--setting-sources user`, the flag that had turned project configuration off. PowerShell still has the variable set, so `claude` is enough, while Bash and Zsh need `CLAUDE_CONFIG_DIR` again:

```bash
CLAUDE_CONFIG_DIR=~/claude-clean/config claude
```